**Glossary: terms for system messages inside a Claude conversation**

These terms apply to `role: "system"` entries in the `messages` array of the Claude Messages API, on the select models that support mid-conversation system messages.

**Carries content.** A system message carries content when it holds `text`, `tool_addition` or `tool_removal` blocks. The API enforces strict placement rules on it and answers a violation with a 400 error. Such a message can never open `messages`, so instructions needed from the beginning go in the top-level `system` field.

**Effort-only message.** This message has empty content and only sets the effort level. Nothing renders at its position. It may be the first entry or follow a turn of any kind, provided that it goes after everything already sent.

**Paused turn.** A paused `assistant` turn ends in a server tool result. A system message directly after it can hold `text` blocks, but the API refuses `tool_addition` and `tool_removal` blocks there. Tool changes, which are in beta, wait until the turn has been resumed and travel in the next system message.

**Turn-scoped message.** A system message marked `clear_at: "next_user_message"` stops rendering once a user message follows. The field needs the beta header `mid-conversation-system-clear-at-2026-08-21`. The message is limited to text: it takes no `tool_addition`, `tool_removal`, `output_config` or `cache_control`.

**Cleared message.** A turn-scoped message that no longer renders is cleared, yet it remains part of the history. Every later request must include it byte-for-byte. On models with preserved thinking, dropping or altering it makes later thinking blocks fail the prefix check, and the request can get a 400 error.